What happened to a tool result of 150k characters in a Claude Managed Agents session after May 19, 2026? The model saw only a shortened preview and a path, while the complete text sat in a sandbox file that the model could open and read. Any output above 100k characters (about 25k tokens) was handled this way automatically, whether it came from an MCP tool or from `agent_toolset`. This behavior is known as spilling the output to a file.